An insurance-quoting vendor's newest client has already created a storage bucket and an encryption key, and its engineers want to connect them this week so their Claude safety data stays with them. The vendor hasn't yet done anything on the client's record.

The order needs to be reversed. With Enterprise Frontier Safeguards (EFS), in beta for customer traffic on select models, a customer who holds their own key and bucket must be eligible. That holds whether or not end users can send open-ended prompts.

The vendor onboards the client first. It checks eligibility on its own systems, marks the client's user profile (the API record identifying that customer's requests) as eligible, and waits for Anthropic to approve it. Only after that approval does it set up the client's bucket and key. If Anthropic has told the vendor that customers apply directly, a separate onboarding procedure applies.